**Reviewing a PR that calls the work endpoints over HTTP**

*A teammate wired up queue stats and stop for our Managed Agents self-hosted environment, with no SDK. What should I verify?*

Check four things.

1. The methods and paths: stats is `GET /v1/environments/{id}/work/stats`, and stop is `POST /v1/environments/{id}/work/{work_id}/stop`.
2. The beta header: both requests carry `managed-agents-2026-04-01`.
3. The credential: these control-plane requests authenticate with `x-api-key`. The environment key, which the worker reads from `ANTHROPIC_ENVIRONMENT_KEY`, is the wrong one here.
4. The deployment target: the code has to run outside the worker host. If shipping it means setting `ANTHROPIC_API_KEY` on the machine that executes the agent's tools, those tool calls can reach an organization-scoped credential, and the PR should move the caller elsewhere.